Protecting participant privacy is the stated reason that one genomics plugin for Claude suppresses small groups in its results. Its Claude marketplace listing says that every response is also aggregated and statistically de-identified. The participants in question belong to a research dataset of exome-sequenced people with linked longitudinal health record data. The plugin to which these claims apply is Helix GenoSphere.